Recovery from a refused Claude API request can be configured in the request itself or in the SDK. Putting it in the request means using the `fallbacks` field, which Claude Platform calls server-side fallback. Putting it in the SDK means using middleware with its own retry rules, which is known as client-side fallback. Either approach serves the purpose of having another model take over the refused request.